Few people find Rafael's online language school through search, and those who do sign up hear nothing after the confirmation message. He wants to fix both problems this month.

Two commands in Anthropic's Marketing plugin address them. `/seo-audit` runs a comprehensive SEO (search engine optimization) audit with five parts: keyword research, on-page analysis, content gaps, technical checks and competitor comparison. That is the command for his visibility problem.

`/email-sequence` designs and drafts multi-email sequences for nurture flows, onboarding, drip campaigns and more. Rafael's silent new students are an onboarding case, so he would use this command for a series of welcome messages. It handles both the design of the sequence and the drafting of the emails. The plugin containing both commands is in Anthropic's GitHub repository anthropics/knowledge-work-plugins.